In a Slack thread, the session link, model and cost are found at the foot of Claude's latest reply only, because the previous reply loses that footer. For managing memory, a member can create, edit or delete workspace and channel memory files from the Activity page's Memory tab, provided the member has the Claude Tag Admin permission. Both changes were listed under Claude Tag in Claude Code 2.1.296 (October 9, 2026).